**Annotated Python: one attempt in a Claude API eval runner**

In this sketch, `call_app` and `write_error` are the developer's own helpers. The first calls the application and returns the API response as a dictionary. The second appends to `errors.jsonl`, the sidecar for attempts with no scorable output.

```python
import asyncio

async def run_attempt(case, rep, allowed_models, ceiling_s):
    try:
        response = await asyncio.wait_for(call_app(case), ceiling_s)
    except asyncio.TimeoutError:
        write_error(case, rep, "timeout")
        return None
    if response["model"] not in allowed_models:
        write_error(case, rep, "served-model mismatch")
        raise RuntimeError(f"wrong model: {response['model']}")
    return response
```

**The ceiling.** `ceiling_s` limits total case time and ignores stream activity. An inactivity timer is not enough, because a hung stream can emit keepalives without end, and only a hard wall-clock limit frees the worker. The timeout is logged as an error and never scored as zero.

**The model check.** `allowed_models` holds the requested model and, for an alias, the snapshot it is documented to resolve to. Read `model` from the response on a smoke case first, then keep the assertion on every call. Any other value, whether from a provider fallback or a capacity reroute, fails the attempt loudly.

**The `rep` argument.** A rep is one planned repetition of a case. The runner must support several, and reported numbers must carry intervals, since a lone rep has no error bar and gaps smaller than run-to-run spread mean nothing.

**Re-runs.** If the calling code runs a whole failed case again, someone has to decide which attempt's grade is kept. The default is strict: passing only on retry is a fail. Usage from all attempts is counted either way.